**`null` for required fields**

`null` is the value that a required field takes in a leaf of the Access Transparency transparency log (beta, Claude Compliance API) when the Activity Feed gives it no value. A leaf is the log entry built from one event. Two served forms lead to `null`: the key is missing from the event, or the key is present with `null`. An empty string is a separate value and is not converted. These two fragments therefore produce different leaves:

```json
"workspace_id":null
```

```json
"workspace_id":""
```